**How a self-hosted Agent Proxy handles Anthropic API connections**

The Claude Tag self-hosted Agent Proxy, a public beta proxy you run in your network, decrypts connections to the Anthropic API by default. Those connections carry model calls, claude.ai connector calls, and the session's transcript. In memory, the proxy keeps the runner and session tokens that the Anthropic API accepts directly; runners are where a self-hosted environment's sessions run. The proxy also sees the secret a runner starts with, either the environment secret or an on-demand runner's single-use secret, and sends it to Anthropic to check it.